Dana advises a family that owns a few private funds on a separate platform, and she wants those holdings acknowledged in her review notes without a page of fund detail. The `/pre-meeting` skill in Anthropic's Claude for Financial Advisors plugin covers this with its held-away alts check, a light read of a connected alternative investments platform such as CAIS or iCapital. When the check finds positions, the prep doc gets one line, cited to that platform. The line gives the number of positions, the platform's own total with its as-of dates where the platform gave one, and upcoming capital calls as the read returned them. The skill tells Claude never to show a total it summed from the platform's rows. Lockups and performance stay off the line, which points to `/alts-brief` for detail.